**Can one Claude Tag block entry stop traffic to all hosts?**

Not with the catch-all host. In the Claude Tag API (beta, Claude Enterprise organizations only), a Bundle's block entry has to name its hosts in a form like `example.com` or `*.example.com`. The value that matches every host, `*`, is reserved for allow entries, and there it can't share the `hosts` list with anything else, which rules out `["*", "example.com"]`. Claude Tag's "Allow all hosts" guidance should be read before such an allow entry is added.